Opsera DevSecOps, a plugin in the Claude plugin marketplace, provides four core analysis tools. They are architecture analysis, security scanning, compliance auditing and SQL security. The plugin's listing says that each of the four produces detailed findings, and that those findings come with severity ratings and actionable remediation steps.